To see every matter and tell which one is active, a user of Anthropic's litigation-legal plugin (claude-for-legal repository) gets a table with this header:

```
| Slug | Client | Matter type | Status | Opened | Active |
```

An asterisk, `*`, flags the active matter, and closed matters from `_archived/*` are shown under their own "Archived" heading if any exist. Status values are taken from the front-matter or opening lines of each file matching `matters/*/matter.md`. The subcommand that does this is `/litigation-legal:matter-workspace list`.